**Everything checks out and it still fails**

The maintainer of an open-source MCP server has worked through the diagnostic checklist for Claude connectors. DNS is public, the server answers, nothing redirects, the firewall logs are clean, and the discovery metadata is valid. Sign-in on claude.ai still breaks, and he isn't sure whom to tell.

When the checklist doesn't find the cause, the failure belongs on the `anthropics/claude-ai-mcp` GitHub issue tracker at https://github.com/anthropics/claude-ai-mcp/issues. For a connection or sign-in failure like his, the report should include:

* the reference ID starting with `ofid_`, shown in the claude.ai error message and page URL
* the server URL
* what the server-side logs show during the attempt

The ID is time-limited, so he should reproduce the failure, copy the value along with the matching logs, and file soon afterward.